**Q: I'm new to this and keep seeing "dynamic workflows" next to "subagents" in the Claude Agent SDK cookbook. What's the difference, and why would I care?**

The difference is who holds the plan. With subagents it sits in the model's context, and with a workflow it sits in a deterministic script. Recipe 08 in anthropics/claude-cookbooks, "Orchestrate Subagents at Scale with Dynamic Workflows" (`08_Dynamic_workflows.ipynb`), draws this contrast and shows how to trigger dynamic workflows from the Agent SDK. Claude writes a JavaScript orchestration script for your task, and a runtime then executes that script in the background across a fleet of parallel subagents. The purpose is to scale beyond what one context window can coordinate.